**Migrated skills, migrated plugins, and the command sandbox**

Migrated skills and plugins arrive in Claude Enterprise on or off as they were in Claude Desktop on the cloud provider, and they bring their hooks and tool permissions. Migrated plugins aren't scanned. The command sandbox in Code sessions doesn't carry over everywhere: it stays on only where the policy or profile itself sets `allowedWorkspaceFolders`, the key that lists permitted folders.